**Prefill and Claude Opus 5.6**

Prefill, the practice of supplying the opening of the model's reply inside the request, can make a call to Claude Opus 5.6 (`claude-opus-5-6`) fail with a 400 error. Forced tool use and sampling parameters carry the same risk on this model. Before carrying prefill over from code written for an earlier Claude model, consult the Claude Opus 5.6 migration guide, whose "Request requirements" heading covers settings that can produce this error.